A conference organizer is assembling an attendee packet from two PDFs. She needs the whole program but only three pages of the venue guide, all in one file.

pdf-lib, a JavaScript library for creating and modifying PDFs, merges by copying pages into a new document. Anthropic's PDF skill reference in anthropics/skills shows both a full and a selective copy:

```javascript
import { PDFDocument } from 'pdf-lib';
import fs from 'fs';

async function mergePDFs() {
    const mergedPdf = await PDFDocument.create();
    const pdf1 = await PDFDocument.load(fs.readFileSync('doc1.pdf'));
    const pdf2 = await PDFDocument.load(fs.readFileSync('doc2.pdf'));

    const pdf1Pages = await mergedPdf.copyPages(pdf1, pdf1.getPageIndices());
    pdf1Pages.forEach(page => mergedPdf.addPage(page));

    const pdf2Pages = await mergedPdf.copyPages(pdf2, [0, 2, 4]);
    pdf2Pages.forEach(page => mergedPdf.addPage(page));

    const mergedPdfBytes = await mergedPdf.save();
    fs.writeFileSync('merged.pdf', mergedPdfBytes);
}
```

Passing `pdf1.getPageIndices()` copies all pages, while an array such as `[0, 2, 4]` copies only those pages. Each copied page is added with `mergedPdf.addPage(page)` before the document is saved.